**Q: I'm estimating usage for Claude Approvals. Which events can kick off a classifier run? Just opening a PR?**

Several more events count. For a custom classifier named in a matching rule, Claude Approvals (public beta, Team and Enterprise plans) can start a run when a pull request opens ready for review, is marked ready, is reopened, or is retargeted. A push that changes the diff can start one, and so can someone rerunning the Claude Approvals check.

Policy changes matter as well. After you merge a change to a policy file, such as one that ends observe mode, Approvals automatically evaluates some open pull requests, and that can start a run on each of them. Every run that calls a model is billed to your organization's usage credits.